Expiry is what ends the usefulness of a stolen app-authentication token in signing in with Claude (beta): until then, whoever intercepted it can present it. So have your identity provider issue JWTs with a short lifetime that stays inside the issuer's maximum, 1 hour unless changed from the default. This JWT, which your back end sends to `auth.claude.com` as proof that the request is from your app, is the client assertion.